An events company's agent juggles venue contracts, speaker emails and ticket figures. When a planner typed "list the rooms by capacity," she got exactly that, with no mention of which rooms were already booked for the keynote she was trying to move.

The request carried no purpose, so the agent had to infer one. Claude Fable 5 tends to perform better when the prompt states the intent, because context lets it connect the task to relevant information. This matters especially for long-running agents that draw on multiple workstreams. A template covers the larger task, the audience and the use of the output:

```text
I'm working on [the larger task] for [who it's for]. They need [what the output enables]. With that in mind: [request].
```

Filled in, it would say she is relocating the keynote for the program director, who needs a room to announce, and then ask for the list.